HTTP 400 with error type `invalid_request_error` can signal that Claude API usage reached a spend limit the organization set for itself. The message then begins with `You have reached your specified API usage limits`, or with `You have reached your specified workspace API usage limits` when a workspace limit is involved. One exception concerns the Claude Code workspace, whose limits are checked separately: Claude Code requests beyond that limit can get a 429 carrying a `retry-after` header instead.